Code that builds a fresh agent on every invocation of a Claude Managed Agents application piles up orphaned agents and pays creation latency for no benefit. An agent is a saved configuration meant to be reused, while a session is the per-run object that points to it. The fix separates setup from runtime: make the agent a single time, keep its `agent_id`, and let every run start only a session. The call to move out of the hot path and into setup is `agents.create()`.